A video editing assistant built on the Claude Messages API has a tool that renders a preview clip, which takes minutes. The whole conversation stalls until rendering ends, even though Claude could be drafting captions in the meantime.

Async tools, launched on the Messages API on December 9, 2026, remove that stall on the platforms and models that support them. The flow has these parts:

1. Declare the wait tool in `tools`, alongside the render tool.
2. When Claude calls the slow tool, reply immediately with a `tool_result` block whose `status` is `"running"`.
3. Claude carries on working.
4. Send the tool's result once the clip is ready.

Claude calls the wait tool when it has nothing else to do or say until a result arrives. To get the types, update to the latest SDK version.